**`MoveTeam` and `ListUnassignedTeamUsers` (Zoom Revenue Accelerator API)**

`MoveTeam` is the operation ID for `PATCH /zra/team/{teamId}/parent_team`, which moves a team to a new parent in the Zoom Revenue Accelerator API. `ListUnassignedTeamUsers` is the operation ID for `GET /zra/team/unassigned_team_users`, which lists unassigned team users and has no team ID in its path. Both are among the 18 Teams operations in the endpoint inventory of the partner-built Zoom plugin in anthropics/knowledge-work-plugins.